To see which certificates are registered on a particular tunnel in the Claude API, a developer sends a GET request that names the tunnel in its path and opts in to the research preview with `anthropic-beta: mcp-tunnels-2026-06-22`. Changes to this preview interface can arrive with no deprecation period beforehand. The operation is part of the Tunnels API and is called List Tunnel Certificates, served at `/v1/tunnels/{tunnel_id}/certificates`.